Getting credentials through environment setup is the first task after choosing a Zoom chat API, and a bot builder's credentials also include the Bot JID. From there the routes split. A developer sending messages as a user with the Team Chat API implements the OAuth flow and then sends a first message. One who picked the Chatbot API builds a first bot and afterwards studies the webhook architecture and its events. Both sequences are the next steps laid out in the Zoom plugin's team-chat API Selection Guide, found in the anthropics/knowledge-work-plugins repository.